The environment selector in Claude Desktop's **Code** tab shows whether SSH settings keys from Claude Code's managed settings took effect. To check, restart Desktop on a computer that received the keys, then open the selector. The name of a deployed SSH connection appears under **SSH** or **Other machines**. When the name isn't visible there, open the **SSH**, **More**, or `Show <count> more` row. The check is meant for users who sign in to Desktop with a Claude account.